**`duration_minutes` for a machine that is still down**

`duration_minutes` is a field of the downtime record used by the breakdown-to-next-report skill in the Claude for Manufacturing plugin. It is null while the machine is still down and is never zero, because a zero would rank an ongoing outage last in a log sorted by minutes. If the production report runs before the machine is back, the record carries the null duration and leads the exceptions. It is also excluded from the minutes ranking, and that exclusion is stated.